**I always assumed local MCP servers were a hobbyist thing. Can a company seriously roll them out to staff using Claude Desktop?**

Yes, and desktop extensions are the way to do it. A desktop extension is an installable package that runs a Model Context Protocol (MCP) server locally on a user's machine. With desktop extensions, an organization can deploy enterprise-grade MCP implementations in Claude Desktop and govern them with fine-grained admin controls.

Those controls belong to organization owners. An owner can upload custom extensions to the organization and can decide, through the desktop extension allowlist, which extensions users have access to. Running locally therefore still leaves the organization in charge of what gets deployed.